# Decision guide: prompt, Skill, Project or subagent

People working in Claude Code, building with the API or using Claude.ai face a choice among building blocks. Anthropic addressed it on March 5, 2026 in "Skills explained: How Skills compares to prompts, Projects, MCP, and subagents," a guide for Claude apps and the Claude Platform that explains what to use when and how to combine the pieces. Its recommendations for four of the blocks sort by need.

**Is the need immediate?** Write a prompt, a natural-language instruction given in conversation. Prompts suit one-off requests ("Summarize this article"), conversational refinement ("Make that tone more professional"), immediate context ("Analyze this data and identify trends") and ad-hoc instructions ("Format this as a bulleted list").

**Must a specialized task be done consistently and efficiently?** Choose a Skill, a folder of instructions, scripts and resources loaded when relevant. Anthropic's cases are organizational workflows (brand guidelines, compliance procedures, document templates), domain expertise (Excel formulas, PDF manipulation, data analysis) and personal preferences (note-taking systems, coding patterns, research methods).

**Should background knowledge inform every conversation?** Set up a Project, a self-contained workspace with its own chats and knowledge base. Projects also serve to separate initiatives and to set a project-specific tone, perspective or approach. Team collaboration with shared knowledge and conversation history is on Team and Enterprise plans.

**Is there discrete work to hand off?** Use a subagent, a specialized assistant in Claude Code or the Claude Agent SDK. Anthropic recommends subagents for specialized tasks such as code review, test generation and security audits, for keeping the main conversation focused, for running several workers in parallel, and for restricting tools to safe operations such as read-only access.